**`MCP_INSPECTOR_LOG_DIR` and `LOG_LEVEL` (MCP Inspector TUI)**

`MCP_INSPECTOR_LOG_DIR` names the directory that holds `auth.log`, the log file written by the MCP Inspector's TUI client. Its default is `~/.mcp-inspector`. `LOG_LEVEL` sets the level of that log, expressed as a pino level name, and defaults to `info`. Only the TUI reads these two environment variables, so setting them does not affect the web client or the CLI.